The Claude Code desktop app received a redesign that Anthropic released on April 14, 2026. Anthropic built the new version to help developers run more Claude Code tasks at once. The release added a new sidebar for managing multiple sessions, a drag-and-drop layout for arranging the workspace, and an integrated terminal and file editor. It also included performance and quality-of-life improvements.